**Q: Claude Code, installed globally with npm, showed a startup message once about not being able to update, and I haven't seen it since. Did the problem fix itself?**

Don't assume so. When an npm global install of Claude Code can't auto-update because the npm global directory isn't writable, Claude Code shows a one-time notice at startup. Since the notice appears only once, its absence afterwards doesn't tell you that the directory became writable.

To see what you can do about it, run this in your shell:

```bash
claude doctor
```

That command prints read-only diagnostics for your Claude Code installation, and for this permission problem it lists the available fixes.